**How to quote and cite the record in a deposition outline**

These steps follow the record-fidelity rules that the deposition-prep skill (litigation-legal plugin, Anthropic's anthropics/claude-for-legal repository) sets for Claude.

**Step 1: Confirm you hold the exact passage.** Quotation marks go around words attributed to opposing counsel, the witness, another deponent, the court or any record document only when the exact passage is in front of you and can be cited. The skill's reason is that an invented prior statement destroys the impeachment, the confrontation of the witness with it, as soon as the witness disavows the words and the transcript fails to back them up.

**Step 2: If the words can't be found, paraphrase.** Drop the quotation marks, attribute clearly and add a verification tag:

```
Witness previously testified that X [verify against record — Tr. p. __].
```

**Step 3: Mark the placeholder and report it.** Never fill the gap. Use the marker below, and flag every `[verify exact quote]` in the reviewer note.

```
[verify exact quote — record cite pending]
```

**Step 4: Test each pinpoint cite against the whole proposition.** A pinpoint cite points to a specific place in the record, such as a transcript page. If the point is that the witness said X, Y and Z on a given date, the cite must support X and Y and Z.

**Step 5: Split or narrow when it falls short.** Where the cite supports only Z, either narrow the proposition or give each statement its own page:

```
said X (Tr. p. 10), Y (Tr. p. 12), Z (Tr. p. 15)
```

A partial cite invites opposing counsel to have the witness read more of the surrounding transcript, at which point the confrontation falls apart.